A bakery is launching a subscription box, and its owner, Léa, has a few sentences describing what she wants to promote on Facebook and Instagram. She has no plan yet for whom to target, how to bid or what the ads should say.

A short brief is the starting point for `meta-campaign-build`, a skill in the Meta Ads Skills by PaidSync.ai plugin on the Claude marketplace. From that brief it plans a complete Meta campaign. The plan covers the objective, the optimisation event (the action the campaign is optimised for), and the budget and bid strategy. It also lays out ad sets with their audiences and placements, and ads with their copy. According to PaidSync.ai's listing, the plugin's skills ask for the user's approval before any change.